**Total silence in a channel shared with another company**

Mentioning `@Claude` in a channel your company shares with a partner company can yield nothing at all: no answer, and no message explaining why. That is Claude Tag's default in Slack Connect channels, where it starts out off. The fix lies with an Owner or a Claude Tag admin, who can enable Claude for that channel, its workspace, or all of Slack. The setting they change is named **How should Claude work in channels with guests**.